The event `claude_plugin_security_scan_completed` tells a Claude Enterprise organization, through the Compliance API Activity Feed, that a plugin content scan ended with `status: completed`. It is emitted whatever the scan's `assessment` is. A scan that ends `errored` emits no event. The event's `plugin_version` field is not a version ID, and no field of a plugin version in the Plugins API corresponds to it.